**Decision guide: read, write, update or delete in a Zoom scope**

The action word inside a Zoom granular scope, which is the OAuth string listed for an API endpoint, does not always repeat the verb in the endpoint's name. These decisions come from the granular scopes reference of the partner-built Zoom plugin for Claude (anthropics/knowledge-work-plugins).

**Working with a Zoom Marketplace app manifest?** If the job is to validate a manifest or export one from an existing app, choose the read scope: `marketplace:read:app` or `marketplace:read:app:admin`. If the job is to update an app by manifest, choose the write scope, `marketplace:write:app` or `marketplace:write:app:admin`, even though the endpoint is called an update.

**Changing a Team Chat channel mention group?** Use `team_chat:write:mention_group` when creating the group and `team_chat:delete:mention_group` when deleting it. For adding channel members to the group, removing members or changing the group's information, pick `team_chat:update:mention_group`, because the write and delete scopes are not the ones listed for those endpoints. Looking at the groups, or at the members of one, calls for `team_chat:read:mention_group`. Each of the four scopes has an `:admin` variant.

**Calling "Perform operations on channels" in Team Chat?** The endpoint name does not mention archiving, but its scope does: `team_chat:update:archive_channels` or `team_chat:update:archive_channels:admin`.

**Reviewing channel activity?** "List channel activity logs" leaves no choice to make, as `team_chat:read:list_channel_activity_logs:admin` is its only listed scope.